**Q: I ran the `transfer_labels` function from the bio-research plugin's scvi-tools skill, and it finished. Where in my AnnData object do the results end up, and what does each field mean?**

Four fields are written to the query object by this function from the skill's label transfer reference in Anthropic's knowledge-work-plugins repository. `obs["predicted_cell_type"]` holds the labels from `scanvi_query.predict()`. `obs["prediction_score"]` is each cell's maximum probability from `predict(soft=True)`. `obs["confident_prediction"]` records whether that score meets the confidence threshold, which defaults to 0.5. `obsm["X_scANVI"]` stores the latent representation of the query cells.

```python
adata_query.obs["predicted_cell_type"] = scanvi_query.predict()
soft = scanvi_query.predict(soft=True)
adata_query.obs["prediction_score"] = soft.max(axis=1)
adata_query.obs["confident_prediction"] = adata_query.obs["prediction_score"] >= confidence_threshold
adata_query.obsm["X_scANVI"] = scanvi_query.get_latent_representation()
```